When an issuer has five rules and a workload's JWT would satisfy the third, Anthropic does not go looking for it. The client has to identify that rule in the request it sends to obtain a Claude API access token. Only the specified rule's match criteria are then tested, and a JWT that fails any one of its configured matchers is not accepted. This by-ID evaluation, with no implicit search, is how federation rules work in Workload Identity Federation.